Targeting settings sit in the host's system, so a campaign draft from the Claude Commerce Agents merchant agent describes its audience and placement as intent and never as already configured. Each draft carries exactly one audience intent and one measurable it should move. Claude is instructed to pass these to `stage_campaign`, the first as the audience and the second as the objective. The `marketing-campaigns` skill in anthropics/commerce-agents sets this requirement.